**I keep seeing a webinar about Claude Code and finance mentioned. What is it, and who presents it?**

The webinar is "Claude Code in Financial Services: From Analyzing Data to Modernizing Legacy Systems," which Anthropic offers on demand. Anthropic's technical leaders present it together with the company's internal finance team, and Anthropic describes it as a deep dive into how Claude Code transforms financial services development workflows. Three speakers are featured: Janak Sevak from Applied AI at Anthropic, Dante Delemos from Financial Services at Anthropic, and Aaron Slodowitz from Finance and Strategy at Anthropic.